Tuning memory store behavior on a self-hosted Claude Managed Agents environment (beta) depends on which worker you run. With the `ant` CLI worker the defaults always apply. Code that builds the SDK's `EnvironmentWorker` can customize the behavior at construction time, and this holds for a worker created inside a webhook handler too. Two options are available there, named in Python `memory_sync_interval` for sync spacing and `memory_sync_deletions` for deletion handling.